**An agent looks the same but behaves differently**

Picture an agent in self-hosted Claude Managed Agents whose definition lists `web_fetch`, shows a pinned region, and requests fast mode. It keeps running with no errors, but it has no fetch tool, the region isn't honored, and it runs at standard speed. A change of inference provider explains all three symptoms. Web tools the new provider doesn't support are left out at run time, `inference_geo` is ignored by a server no longer on `anthropic`, and `speed` set to `"fast"` has no effect when the server has stopped accepting fast mode for that model.